"Not permitted" is the short list of hard lines in Claude Academy's example nonprofit AI use policy. It applies to everyone and has no exception process. Its four items are: entering client health or disability records, unless the organization has the HIPAA-ready version of Claude (Enterprise plans only); using Claude's output as the final decision on a client's eligibility, benefits or services; anything that impersonates a real person; and using a personal Claude account, or any other AI tool, for work covered by the policy.